A writing app has two features on the Claude API: one reads whole manuscripts and returns a short critique, and the other drafts long chapters from a brief outline. Requests get throttled at busy times, and the developer can't tell whether reading or writing is to blame.

Responses report input and output token rate limits separately:

```
anthropic-ratelimit-input-tokens-limit
anthropic-ratelimit-input-tokens-remaining
anthropic-ratelimit-input-tokens-reset
anthropic-ratelimit-output-tokens-limit
anthropic-ratelimit-output-tokens-remaining
anthropic-ratelimit-output-tokens-reset
```

In each group, `-limit` is the maximum number of tokens allowed within any rate limit period. The `-remaining` header is the number left before being rate limited, rounded to the nearest thousand, and `-reset` is the time of full replenishment in RFC 3339 format.

Logging both `-remaining` values locates the bottleneck. Low input tokens point toward the manuscript feature, while low output tokens point toward chapter drafting.